**`usage.iterations` and `fallback` blocks for debugging**

`usage.iterations` is the response field that lists each model that ran for a request, in order. It is the place to read the attempts when debugging server-side fallback, the Claude API beta (`server-side-fallback-2026-07-01`) that retries a refused request on another model. The response's `fallback` blocks add the other half of the picture: they give the category of each refusal.